**`gen_ai.conversation.id` on Claude Code spans**

`gen_ai.conversation.id` is an OpenTelemetry GenAI semantic convention attribute that Claude Code v2.1.300 or later adds to its beta trace spans. On the main session's spans it holds the session ID, and on a subagent's spans it holds that subagent's `agent_id`. The `OTEL_METRICS_INCLUDE_SESSION_ID` setting has no effect on it. Two exceptions apply: most in-process teammate spans leave the attribute out, and some spans from a subagent or an in-process teammate include the session ID.